A grant or RFP (request for proposals) response can be technically excellent and still score zero if one required form is missing. That risk determines the order of work in the grant-rfp-writer skill, part of Anthropic's Small Business plugin in the anthropics/knowledge-work-plugins repository on GitHub. The compliance matrix, which lists what the solicitation demands, comes ahead of all writing, and drafting follows it. The skill's drafting reference sums up the ordering as "Mechanics first, prose second."